Kenji has no interest in drafting protocol text. He likes fixing flaky test setups and writing small utilities that make other developers faster, and he assumes this kind of work will never earn him a role in the Model Context Protocol (MCP) project.

SEP-2148, the MCP Contributor Ladder (a Specification Enhancement Proposal created 2026-01-15, Final status), recognizes code contributions as a pathway to advancement. That pathway includes SDK development (TypeScript, Python, etc.), testing infrastructure, and tooling and developer experience. Kenji's test repairs fall under testing infrastructure and his utilities under tooling. Code is one recognized pathway among several, alongside specification work, documentation, community building, and quality and security. All pathways can lead to Maintainer, with the specific scope aligned to the contribution type. He can begin with issues tagged `good-first-issue` or `help-wanted`.